Member, course, progress and timing all sit in one Claude Academy record from the Admin API for Claude Enterprise organizations. The member is in `actor`, which has `type` and, for a `user_actor`, `user_id` and `email_address`. The course is in `course_id` (such as `acco_tk9do23ky8ac`) and `course_title`. Progress is in `status`, with `type` and, in a completed example, `completed_at`. Timestamps are `created_at`, `updated_at` and `badge_issued_at`. The record has an `id` such as `acen_01HXYZABCDEFGH`, and its `type` is `academy_enrollment`. Records arrive in the `data` array beside `next_page`; if the array is empty, no enrollments count toward the organization.